A script that builds a deployment dropdown for a restaurant chain's menu-translation service lists every workspace except one: the default workspace, which is the one the team wants to pick.

On Claude Platform a workspace ID looks like `wrkspc_01AbCdEfGhJkLmNpQrStUvWx`, and there are two places to get it. The Admin API's List Workspaces endpoint returns IDs, but it includes the default workspace only when the call passes `include_default=true`. Adding that parameter fills the gap in the dropdown.

For a one-time lookup, the Claude Console is enough. The Workspaces page at `platform.claude.com/settings/workspaces` has an **ID** column, and it lists the default workspace along with the others. The ID found either way is the value for the `anthropic-workspace-id` header, which a Developer API key scoped to the organization needs on each Claude API request.